On a slow Friday, a QA tester wants to type into a browser window and watch the text land in his Claude Code session, with no accounts to create on any chat service.

Fakechat, the demo channel for Claude Code, does this in a few commands. Channels are MCP servers that push events into an open session. They are in research preview and need a claude.ai login or a Console API key, and the pre-built plugins require Bun. Team, Enterprise, and managed Console organizations need an admin to enable channels.

He runs `claude` and installs the plugin at the prompt:

```text
/plugin install fakechat@claude-plugins-official
```

After `Plugin is now active.` appears, he exits and restarts with the channel enabled:

```bash
claude --channels plugin:fakechat@claude-plugins-official
```

The fakechat server starts automatically. He opens `http://localhost:8787` in his browser, types a message, and reads Claude's answer in the same chat UI.